**In a pod, with `kubectl` and an IAM OIDC provider?**

When code runs inside an EKS pod, the cluster has an IAM OIDC provider enabled, and you have `kubectl` access, a shorter route to Claude API Workload Identity Federation is open. Kubernetes itself projects an OIDC-compatible token into the pod, and the Anthropic SDK picks it up from a file, which removes the STS call and two AWS configuration steps. Outside a pod it is unavailable. The route is the EKS projected service-account token path.